Mid-session changes to effort and to the tool list forced cached tokens to be written again in Anthropic's August 24, 2026 triage-agent test on Claude Sonnet 5 with the 5-minute cache. The effort change rewrote 39,000 tokens and the added tool rewrote 60,000, for $0.23 USD per session in cache re-writes. Sessions that made both changes together on the first request after the first compaction, once the conversation had been summarized, cost $0.20 USD less each, with a 95% confidence interval of $0.11 USD to $0.29 USD.